`recurrence` is an enum field in the evidence block of the supplier-caused flag contract in Anthropic's claude-for-manufacturing plugin, the payload that `root-cause-capa` sends to `supplier-quote-request`. Its behavior is marked "Degrades" rather than required. It accepts four values: `first_occurrence`, `recurrence_prior_capa_held`, `recurrence_prior_capa_failed` and `no_searchable_history`. The middle two refer to a prior CAPA, a corrective and preventive action.